A solo backend developer at a bike-share operator is coding a nightly job that calls Claude to plan which docks need rebalancing. Dock counts come from a Model Context Protocol (MCP) server on the operator's private network. No one will chat with this job in claude.ai; it is the developer's own program, built on the Messages API.

That makes it a case for MCP tunnels on Claude Platform. An MCP tunnel gives Claude a path to a private MCP server, and the Claude Platform version serves apps and agents that a developer builds with the Messages API or Managed Agents. If the job were later rewritten on Managed Agents, the product would stay the same.

On Claude Platform, MCP tunnels are in research preview, so the developer must request access to the preview before setting one up. The tunnel's connections start inside the operator's network, with no inbound firewall rules needed.